Items yielded by `client.messages.batches.results(message_batch.id)` in the Anthropic Python SDK each describe one request from a Message Batches API batch on the Claude API. `result.custom_id` repeats the label that the caller gave the original request. `result.result.type` states the outcome as `"succeeded"`, `"errored"`, `"canceled"` or `"expired"`. The `match/case` form below needs Python 3.10+; older versions use `if/elif` chains.

```python
for result in client.messages.batches.results(message_batch.id):
    match result.result.type:
        case "succeeded":
            print(f"[{result.custom_id}] Succeeded")
        case "errored":
            print(f"[{result.custom_id}] Errored")
        case "canceled":
            print(f"[{result.custom_id}] Canceled")
        case "expired":
            print(f"[{result.custom_id}] Expired")
```